**Q: Claude Team, four Premium seats and four Standard. If I add a fifth Premium seat tomorrow, do we get $580 in API credit?**

You'd get $500 USD, and not tomorrow. A Claude Team plan pools its monthly Claude API credit at $100 USD per Premium seat and $20 USD per Standard seat, which puts your current pool at $480 USD. The fifth Premium seat would bring the sum to $580 USD, but the pool stays capped at $500 USD.

As for timing, added seats count from the next billing month's credit. Each monthly credit is based on the seats on the plan at the start of that billing month, so this month's $480 USD doesn't grow mid-month.